# Three Sonnet starting points compared: Claude Sonnet 5, 5.5, and 5.6 to Claude Opus 5.6

Messages API code that runs on a Sonnet model needs different edits for Claude Opus 5.6 (`claude-opus-5-6`) depending on the Sonnet version. The table compares five of the migration steps.

| Area | From Claude Sonnet 5 | From Claude Sonnet 5.5 | From Claude Sonnet 5.6 |
|---|---|---|---|
| Thinking type | Remove `disabled` | Remove `between_tools` | No step |
| Advisor and fallback models | Use a supported advisor with the advisor tool, and expect encrypted advice | Replace any Sonnet model named as an advisor or fallback | Replace any Sonnet model named as an advisor or fallback |
| Computer use | Move to the toolset and update the agent loop | On Amazon Bedrock, replace `computer_20251124` with the toolset | No step |
| Effort level | Set it explicitly | Set it explicitly | No step |
| Several accounts | Keep each conversation in its original account or a linked one | No step | No step |

A fallback is the model that retries a refused request.

Opus starting models share some of these rows. Claude Opus 5, 4.8, 4.7, 4.6, 4.5, and 4.1 follow the Claude Sonnet 5 column for thinking type, computer use, and accounts. Claude Opus 4.8, 4.7, and 4.6 also follow it for the advisor tool. Claude Opus 5.5 takes the accounts step and the Amazon Bedrock `computer_20251124` step. The explicit effort step covers Claude Opus 5, 4.8, 4.7, 4.6, and 4.5.

Two related steps belong to Opus models only. Thinking budgets give way to an effort level when the code comes from Claude Opus 4.6, 4.5, or 4.1. Requests that ask for fast mode need a check when it comes from Claude Opus 5.5, 5, or 4.6.